**Q: Am I right that runbooks from the Operations plugin's `/runbook` skill show who owns the task and when it was last run, right at the top?**

Yes. The template in Anthropic's anthropics/knowledge-work-plugins repository opens like this:

```markdown
## Runbook: [Task Name]
**Owner:** [Team/Person] | **Frequency:** [Daily/Weekly/Monthly/As Needed]
**Last Updated:** [Date] | **Last Run:** [Date]

### Purpose
[What this runbook accomplishes and when to use it]
```

After the task name, the header gives the Owner, which may be a team or a person, and the Frequency, which is daily, weekly, monthly or as needed. It carries two separate dates, Last Updated and Last Run. The Purpose section comes next and states what the runbook accomplishes and when to use it.